**Testing state, event loops and authentication in the Browser Use Demo**

Thread safety, error recovery, environment variable handling and lambda evaluation during state initialization are checked in one file of the Browser Use Demo test suite, in Anthropic's claude-quickstarts repository. That file also tries three helper functions under varied conditions: different providers and key states for `authenticate()`, various loop states for `get_or_create_event_loop()`, and both fresh and partial initialization for `setup_state()`. Its name is `test_streamlit_helpers.py`.